**Q: I assume the Aiwyn Tax plugin for Claude exposes just a single calculate call. Correct?**

No. Aiwyn Tax (formerly Column Tax), the Claude marketplace plugin that estimates federal and state taxes with Aiwyn's tax engine, provides nine tools. One of them is named `calculate_tax`, and eight more sit alongside it. The full set, in the order the marketplace listing gives them:

1. `check_tax`
2. `calculate_tax`
3. `tax_years`
4. `tax_jurisdictions`
5. `tax_namespace_schema`
6. `tax_namespaces`
7. `tax_simple_return`
8. `generate_tax_pdf_tool`
9. `generate_uuid_v5`

Watch the spelling of two similar names: `tax_namespace_schema` uses the singular "namespace", while `tax_namespaces` is plural. Only `generate_uuid_v5` lacks "tax" in its name.